**"Host key changed or not trusted" in Claude Desktop's connection test**

The connection test uses this message for a host key failure when Claude Desktop connects with its built-in SSH client. A changed or untrusted key isn't the only trigger. The built-in client also fails the check when it can't run `ssh-keygen`, even if the key is already known. Where the device blocks `ssh-keygen`, such as through an application control policy, allow the program to run.